**A git setting that once produced a false clean tree in Claude Code**

A repository configured with `status.showUntrackedFiles=no` could lead Claude Code to conclude that the tree was clean when it was not. The affected component was the git status check performed by auto mode. On August 19, 2026, Claude Code 2.1.236 closed the gap, so that this repository setting stopped being able to mislead auto mode's check.